**Tracing federated Claude API spend to its identity provider**

Usage from a federated identity can be traced to whichever trusted party vouched for the caller. An AWS caller shows the bound account in `account_id` and the AWS-signed ARN of the requesting IAM principal in `signed_principal`. Azure shows the bound subscription in `subscription_id`, Google Cloud shows the bound project in `project_number`, and OIDC shows the federation issuer's URL in `issuer`. These four shapes, typed `aws`, `azure`, `gcp` and `oidc`, belong to the `provider` object of a `federated_actor` in Get Cost By Dimension (`GET /v1/organizations/analytics/cost`, in beta).